**Sizing the workspace for attached files and outputs**

Attached files, agent outputs, and the working directory of a session all have to fit in the sandbox workspace once files are copied in and out. For self-hosted Claude Managed Agents on Kubernetes, with the Files API in preview, the setting to raise is `sandbox.workspace.size`. The switch for the copying itself is `sandbox.files.enabled`, which takes the value `true`. Both edits are made per environment, so a deployment with several environments changes each environment's sandbox values file.